Claude Haiku 5.5 can be called from seven platforms. Five of them use the model ID `claude-haiku-5-5`: the Claude API, Microsoft Foundry, Claude Platform on AWS, Claude Models on Google Cloud (Google managed), and Claude Models on Google Cloud (Anthropic managed). The remaining two are Amazon Bedrock, where the ID is `anthropic.claude-haiku-5-5`, and Amazon Bedrock (bedrock-runtime), where it is `global.anthropic.claude-haiku-5-5`.